**Q: I was about to clear all the cell outputs before submitting to Claude Cookbooks, but a colleague said they're supposed to stay in. Is she right?**

She is. The CLAUDE.md file in anthropics/claude-cookbooks says to keep outputs in notebooks, and notes that this is intentional, for demonstration. Leave them in when you submit.

That is one of three notebook rules in the file. The second is one concept per notebook, so two separate ideas belong in two notebooks. The third is to test that each notebook runs top-to-bottom without errors, meaning from the first cell through to the last. For a review of notebook quality, the repository offers the `/notebook-review` slash command in Claude Code and CI.